Capacity has to be managed and misuse has to be prevented on the Claude API, and the platform addresses these needs by restricting usage in two ways. It caps what an organization's usage can cost in a month, and it caps how many requests and tokens the organization can use in a minute. The API enforces both restrictions, known respectively as spend limits and rate limits.